**I use Claude Code on a Mac and on Linux. Is it "option" or "alt" in keybindings.json, and what other modifier names exist?**

Either works, because Claude Code treats them as names for the same modifier. The accepted names in `~/.claude/keybindings.json` fall into four groups:

- `ctrl` or `control` means the Control key.
- `shift` means the Shift key.
- `alt`, `opt`, `option` and `meta` all mean Alt on Windows and Linux, and Option on macOS.
- `cmd`, `command`, `super` and `win` all mean Command on macOS, the Windows key on Windows, and Super on Linux.

So `alt+p` and `option+p` describe the same shortcut on both of your machines. Be careful with the fourth group: Claude Code detects it only in terminals that report the Super modifier, and most terminals don't send it.